Whenever it gets throttled, an auction house's lot-description generator sleeps for a hard-coded two minutes. The developer picked that number blind, assuming that the timing hints OpenAI used to send would vanish once the OpenAI Python SDK was pointed at `claude-opus-5-6`.

They remain available. The OpenAI SDK compatibility layer, Anthropic's way of serving official OpenAI SDK clients from `https://api.anthropic.com/v1/`, fully supports three headers about when to resume:

- `retry-after`
- `x-ratelimit-reset-requests`, the reset header for the request limit
- `x-ratelimit-reset-tokens`, the reset header for the token limit

The generator can drop its fixed pause and schedule the next attempt from these headers, under the same names it knew from OpenAI. The underlying limits are Anthropic's standard limits for the `/v1/messages` endpoint. Since the layer exists mainly to test and compare model capabilities, it is not regarded as a long-term solution for most use cases.